**Q: I heard everyone using Claude Code on the web now gets a Fast mode toggle. I don't see one, so is my account broken?**

The toggle isn't shown to everyone, so its absence doesn't have to mean a fault. The Claude Code 2.1.281 changelog lists a Fast mode switch added to the composer's model menu in cloud sessions of Claude Code on the web. It appears when two conditions hold: your plan includes fast mode, and the model you have selected supports it. If either condition isn't met, the switch isn't shown, so check both the plan and the selected model.